A bioinformatics researcher reviewing Claude's edits to a parsing script has four small objections. He has been typing messages such as "around line 80 of the loader, the variable name is confusing" into the chat, one at a time.

Line comments in the diff view of Claude Desktop's Code tab attach each note to the exact line. He hovers over a line, clicks the **+** that shows up next to its line number, types the note in the comment box, and presses **Enter** to add it. He repeats this for the other three lines.

To send the whole batch, he presses **Cmd+Enter** on macOS or **Ctrl+Enter** on Windows. Claude reads the comments, makes the requested changes, and presents them as a new diff for him to review.